A support lead for an online book club hears that the video page works for most members but stays blank for a few who run browser extensions that hide advertising. She passes the reports to the club's developer and asks where to look first.

One documented cause appears in the CDN example for the Zoom Video SDK in the Zoom plugin, part of the anthropics/knowledge-work-plugins repository. A comment there warns that some environments and ad blockers may block source.zoom.us. Its advice is to allowlist that domain or to use a permitted fallback strategy. The example itself loads the SDK from the relative path `js/zoom-video-sdk.min.js`:

```html
<!-- Some environments/ad blockers may block source.zoom.us. Allowlist or use a permitted fallback strategy. -->
<script src="js/zoom-video-sdk.min.js"></script>
```

The warning says blocking may happen in some setups; it does not describe it as universal.